**`README.md` in a design system**

`README.md` describes a brand in words within a design system for Claude Desktop on third-party (3P) 5.11492.0 or later: its voice, its look, and the rules that always apply. Claude reads the whole file every time, so it should stay short. The file is also how Claude finds the rest of the design system, so it should name each other file by its path. Skills for Claude to follow can be listed in it, but Claude may not always use them. For that reason, the most important rules are written directly in `README.md`.